A reviewer on anthropics/anthropic-sdk-csharp, the official C# SDK for the Claude API, wants a real incident to show a colleague why skipping code on older frameworks is risky.

The repository's CLAUDE.md records one. The member `HttpStatusCode.TooManyRequests` is missing on netstandard2.0, one of the SDK's targets. A compile guard around it once silently disabled 429 retries for every netstandard2.0 consumer. Casting the numeric status code would have kept those retries:

```csharp
(HttpStatusCode)429
```

The guide uses the incident to support its rule that behaviour should be the same on every target. When an API is missing on netstandard2.0, contributors use an equivalent that exists everywhere or add an internal shim instead of compiling the behaviour out.